The assistant turn in progress determines whether the Claude API honors extended thinking, the deprecated `budget_tokens` setting for earlier models such as `claude-opus-4-5-20251101`. That turn has to start with a thinking block. When it doesn't, the API raises no error: it serves the request with thinking off, and the response contains no thinking block. To restore thinking, send the assistant turn back whole, with its thinking block in first position. The usual causes are tool-loop code that drops the block and a request that ends with a prefill.